**I'm fairly new to Python and have never written threaded code. Can I still work through the session memory compaction recipe?**

You can. The Claude Cookbook's "Session memory compaction" recipe (January 2026) lists familiarity with Python threading as helpful but not required, even though it uses background threading. What it does expect is a basic grasp of how to call the Claude API and how messages are formatted. On the tooling side, you need three things: Python 3.11 or a newer version, an Anthropic API key, and the Anthropic SDK. Check your Python version first, since anything older than 3.11 falls below the stated requirement.